Claude Models on Google Cloud (Anthropic managed) is called from the `ant` CLI with Google Application Default Credentials, which take the place of `ant auth login` or an API key. After those credentials are set up, the CLI needs a project ID and a workspace ID. Pass them with the flags `--google-cloud-project` and `--google-cloud-workspace-id`, or set the environment variables `ANTHROPIC_GOOGLE_CLOUD_PROJECT` and `ANTHROPIC_GOOGLE_CLOUD_WORKSPACE_ID`.